The Legal Builder Hub cold-start interview, a skill in the anthropics/claude-for-legal repository, builds a practice profile from five questions. They cover practice area, industry, team size, the task the user does most, and tooling comfort. For the fourth question, "What's the thing you do most?", the skill gives examples such as contract review, compliance, launch reviews, deal support and brief writing. The answers are used to recommend a starter pack of skills.